**`resized_size` handles numbers, not pixels (Python)**

`resized_size`, Anthropic's reference helper, receives a width and a height and returns the dimensions Claude would resize the image to. It never touches the image data. With its standard-tier defaults, `resized_size(1075, 1520)` yields `(924, 1307)`. Applying that result is the job of your image library, such as Pillow.

```python
import math

def count_image_tokens(width, height):
    return math.ceil(width / 28) * math.ceil(height / 28)

def resized_size(width, height, max_edge=1568, max_tokens=1568):
    def fits(w, h):
        return (
            math.ceil(w / 28) * 28 <= max_edge
            and math.ceil(h / 28) * 28 <= max_edge
            and count_image_tokens(w, h) <= max_tokens
        )

    if fits(width, height):
        return (width, height)
    if height > width:
        resized_h, resized_w = resized_size(height, width, max_edge, max_tokens)
        return (resized_w, resized_h)

    aspect_ratio = width / height
    lo, hi = 1, width
    while lo + 1 < hi:
        mid = (lo + hi) // 2
        if fits(mid, max(round(mid / aspect_ratio), 1)):
            lo = mid
        else:
            hi = mid
    return (lo, max(round(lo / aspect_ratio), 1))

print(resized_size(1075, 1520))  # (924, 1307)

# With a Pillow image:
# image.resize(resized_size(*image.size))
```